**Claude Desktop has a new setting I want to enforce by policy. Must I upgrade the Claude apps gateway before it will accept the key?**

Since Claude Code 2.1.295 (October 8, 2026), no upgrade is required for that. The gateway ships with a bundled schema describing Claude Desktop's settings. The release changed what happens when a `desktop` policy contains a key missing from that schema: the gateway starts, gives a warning, and serves the key anyway. New Claude Desktop settings can therefore be rolled out on the gateway you already run. Expect the startup warning for any key the bundled schema doesn't know, and use it as a prompt to check the key's spelling.